`inferenceModels` ("Model list") is an object-array key in Claude Desktop on 3P, available since 1.2581.0. It names the models to show in the model picker, and they replace any that the app discovers. The first entry is the default model. An entry is either a model ID string or an object whose `name` attribute is required:

```json
[
  {"name": "claude-sonnet-5",
   "supports1m": true},
  "claude-opus-4-8"
]
```